**Sentry × Claude Managed Agents: current location**

Sentry × Claude Managed Agents is an example app that runs scheduled Sentry triage on Claude Managed Agents, Anthropic's hosted runtime for stateful, tool-using agents. It used to live in the anthropics/claude-cookbooks repository under `managed_agents/sentry`, and it has since moved to the Claude Quickstarts repository. Its path there is `claude-quickstarts/managed-agents/sentry`:

```
https://github.com/anthropics/claude-quickstarts/tree/main/managed-agents/sentry
```

The old cookbooks folder now carries a README announcing the move.